**`setup.force=true` in a Helm upgrade of an MCP tunnel**

Adding `--set setup.force=true` after `-f values.yaml` is part of rerunning the setup component on a Helm install of a Claude Enterprise MCP tunnel, without Argo CD, right after the stored domain is removed. Fill in your recorded chart version and digest, and replace `mcp-tunnel` if your install has another name. Research preview tunnels need release 3.0.0 or later.

```bash
helm upgrade mcp-tunnel \
  oci://us-docker.pkg.dev/anthropic-public-registry/charts/tunnel:<chart-version>@<chart-digest> \
  -n mcp-tunnel \
  -f values.yaml --set setup.force=true &&
  kubectl -n mcp-tunnel rollout status deployment/mcp-tunnel &&
  kubectl -n mcp-tunnel get pods -l app.kubernetes.io/component=gateway
```